**Contextual BM25**

Contextual BM25 applies chunk-specific context to BM25 search. The context is the same text produced for Contextual Embeddings, the technique that adds relevant context to each document chunk before embedding it. Used as a hybrid search in a Retrieval Augmented Generation (RAG) system for Claude, Contextual BM25 improves retrieval performance further. The Claude Cookbook guide "Enhancing RAG with contextual retrieval" introduces it after Contextual Embeddings.